# Troubleshooting: the MCP Inspector does not match the course pictures

**Symptom.** You are following the Claude Academy course "Building with the Claude API" and have run `mcp dev mcp_server.py` to open the MCP Inspector, the browser-based server tester in the Python MCP SDK. The picture of the first screen shows a transport type of STDIO, the command `uv`, a "Connect" button and the status "Disconnected". Your screen looks different, and the buttons named in the instructions are missing.

**Cause.** That picture shows the version 1 dashboard as it appears before a server is connected. The `mcp dev` command now starts version 2, which has different controls and needs Node.js 22.19 or later.

**Fix.** Confirm that your Node.js installation meets the 22.19 minimum, and then translate each version 1 instruction into its version 2 equivalent:

| Goal | Version 1 | Version 2 |
|---|---|---|
| Start and connect to the MCP server | Click "Connect" on the left side | Turn on the switch on the server's card |
| See the available tools | Click "List Tools" in the Tools section | Open the Tools tab, which lists them with no such button |
| Run the selected tool | Click "Run Tool" | Click "Execute Tool" |

**If only one control is missing.** A Tools tab without "List Tools" is normal in version 2, since the tools are already listed there. The same holds for "Run Tool": the action still exists, and the button now reads "Execute Tool". When you cannot find "Connect", look at the card for your server and use its switch.